Farah builds front-end components in VS Code and often types into a file while Claude Code works alongside her. Claude proposes a change to a stylesheet and shows it as a diff, a comparison of the old and new text. She accepts it, and an error appears containing `their editor did not confirm in time that it had saved their own changes to the file`.

The message refers to Farah and her editor. VS Code did not report quickly enough that her own edits to that stylesheet had been saved.

Recovery takes two steps, in order. Farah saves the file in VS Code herself. After that, she asks Claude to make the edit again, for instance with "I've saved the stylesheet, please redo that change." This fix applies when the message shows up after accepting a diff in VS Code.